`kubectl -n mcp-tunnel delete secret` removes the stored credentials of a Helm-installed Claude Enterprise MCP tunnel. First find the `mcp-tunnel` Secret and each one you created for a token, certificate authority, or certificate with `kubectl -n mcp-tunnel get secrets`. Then change this command to name all of them:

```bash
kubectl -n mcp-tunnel delete secret mcp-tunnel tunnel-connect
kubectl -n mcp-tunnel get pods,secrets
```

The second line is the check. Its list should show nothing from this install, apart from any renewal pods that stay on Argo CD.